**Q: My company caps how much I can spend on Claude. Will I know when I hit the cap while working in a Cowork project, and can I request more?**

Yes to both, in a setup where your organization deploys Claude Desktop with its own model provider and has turned on the project coordinator. When you reach a spend limit that your organization set in its Claude apps gateway, a card appears in the chat to tell you so. Look above the message box as well: a notice there lets you ask for more.